**Research, writing, and plans: three Claude Opus 5.6 habits**

Claude Opus 5.6 departs from Claude Opus 5.5 in three habits, each adjustable by prompt:

- **Research:** given search or document tools, it might read more, at times beyond what the task requires. Ask it to stay focused if costs climb.
- **Writing:** it's more concise, and rarely too terse for detailed work like legal review. Request full detail there.
- **Plans:** during agentic coding it might call tools before describing its plan. Ask for progress updates if users need the plan first.

Add these prompts in new conversations so that earlier turns aren't edited.